**Is List Slack Workspaces a reliable inventory of an Enterprise Grid?**

No. The Claude Tag API leaves out Slack Enterprise Grid workspaces that aren't set up, so the call can return fewer workspaces than your Grid contains, even after you read every page. An audit has to check claude.ai for the missing ones.

This matters for scripts that call List Slack Workspaces and then List Slack Channels for each result: a workspace absent from the first list never enters the loop. If your organization connected a Grid, also list the channels stored under the Grid's ID. The Claude Tag API is in beta and open to Claude Enterprise organizations only.